**Turns triggered by events or by a budget change**

Sending events to a Managed Agents session can start turns, and raising or removing the session budget can resume them. In an OpenTelemetry trace, each such turn is an `anthropic.session.turn` span placed under the Claude API's span for the request responsible, alongside MCP client spans. That API span nests under the matching Anthropic SDK span. Turns started by events hang from `anthropic.sessions.events.send`, and turns resumed by a budget change hang from `anthropic.sessions.update`.